In the prototype of a grant-proposal drafting tool, everything runs under the founder's own login. Now that nonprofits will pay for their Claude usage through their own organizations, the team needs to know which identity the server acts as when it charges one of them.

Claude Platform OAuth answers with a service account, which is a non-human account in your Claude organization, meaning your company's organization account with Anthropic. The specific one that matters is your app's operator service account: the account your back end authenticates as to bill a customer.

So the identity behind billing isn't the founder or any other employee, and it belongs to the drafting tool's organization rather than the nonprofit's. Requests that bill a customer go to the Claude API at `https://api.anthropic.com`. Claude Platform OAuth is a beta service, so it can change and might not be suitable for production use.